**Comparison: two ways to put a product in an avatar's hands with QuickDesign**

For UGC video in which an avatar holds, wears or interacts with a product, the confirmation rules of the QuickDesign skill (anthropics/claude-plugins-community) describe two paths into Seedance 2.0 R2V, the reference-to-video model. One begins with a banana edit, an image edit made with a Nano Banana model. The other skips it.

| | Banana edit pre-stage | Direct R2V multi-ref |
|---|---|---|
| Input to Seedance | One composed avatar+product image, fed as a single `@Image1` | Avatar and product as two separate `--reference-image` flags |
| When the composition forms | Before the video, as a still | During video generation |
| Cost | About 12-48 credits extra | Cheaper |
| Visibility | Agent and user see it before paying for the 12s video | Unseen until the video lands |
| Risk noted | Lower drift mid-render | Segment wasted if the avatar does not hold the product naturally |

The skill does not treat either path as universally right. Pre-staging is its safer default for first-time UGC with a new avatar and a new product. Direct multi-ref is fine for repeat work where the avatar's identity is known to render cleanly.

This choice also determines which confirmation gates apply. Gate 1 is the plan summary shown before any generation, and Gate 2 is the user's visual approval of a banana edit. A talking-head segment that uses the original source reference with no edit has nothing newly rendered to approve, so only Gate 1 applies to it. Going without an edit is still a real decision under the skill, and Claude is told to state the chosen path in the plan summary so that the user can flip it before generation starts.